**Disconnect** is the control for switching Claude's Microsoft 365 connector between a work or school account and a personal Microsoft account on Free, Pro, Max, and Ultra plans. Go to your connectors at claude.ai/customize/connectors/yours, select **Microsoft 365**, and select **Disconnect**, which appears on the page or in its three-dot menu. Then connect again. Team and Enterprise plans support work or school accounts only.